**Q: How do I see and remove the write grants srt leaves behind on Windows? One was on a drive I no longer have.**

Anthropic Sandbox Runtime (srt) on Windows (alpha) keeps write grants on `allowWrite` roots between sessions, and the bundled `srt-win` helper manages them:

```bash
srt-win user status                # lists the kept grants
srt-win acl forget <root>          # removes one root's grant
srt-win acl forget --all           # removes all of them
srt-win acl forget --all --force   # drops the record of a root that cannot be located
```

Running `windows-uninstall` removes the kept grants too. Your missing drive is the case for the last command: when a kept root can no longer be located, `srt-win acl forget --all --force` drops its record and reports it.